**Q: I marked a customer for EFS and keep refreshing the Console, waiting for an "Approved" badge. How long does this take?**

That badge won't appear. For Enterprise Frontier Safeguards (EFS), the Claude Console displays **Pending** or **Rejected**, and it shows nothing when a customer is approved. To confirm an approval, retrieve the user profile with `GET /v1/user_profiles/{id}` and read `programs.efs`.

Timing is typically short: Anthropic usually decides within seconds. Approval isn't guaranteed, though. Anthropic can still decline a customer whose user profile you marked as eligible, so check the outcome before treating the customer as approved.